A sales-coaching product keeps notes in a Claude Managed Agents memory store and shows them in a browser view. After adopting the `agent-memory-2026-07-22` beta header, the developer finds that the sort control does nothing, deep listings fail, and partial-name filters no longer behave as before.

All three symptoms follow from how the header changes this endpoint:

```
GET /v1/memory_stores/{memory_store_id}/memories
```

Results now arrive in a stable order that the server defines, and both `order_by` and `order` are ignored, so custom sorting belongs in the app. The `depth` parameter must be `0`, `1`, or absent, and any other value gets a `400` error. A `path_prefix` has to end in `/`, and it matches complete path segments where it previously matched a substring. A prefix such as `clients/ac` is therefore invalid as a way to search for partial names.